**Q: I assume the organic-traffic-insights skill in the Windsor.ai plugin can compare traffic across several tools at once rather than one at a time. Have I got that right?**

Yes. In the Windsor.ai for Organic Traffic plugin for Claude, `organic-traffic-insights` is described as reporting, ranking, comparing and trending organic search and website traffic across multiple sources through Windsor.ai. Those sources include Google Search Console, Google Analytics 4 (GA4), Google Business Profile, Bing Webmaster Tools, PageSpeed Insights and Semrush. That cross-source reach sets it apart from skills like `google-search-console` or `google-analytics-4` in the same plugin, each of which is centered on a single Google product.